`budget_reached` marks a Claude Managed Agents session that has paused at its budget. In that state the session accepts only settle events, which makes it one of two exceptions to the rule that events queue on a `running` or `idle` session. The other exception is `stop_reason: requires_action`, a session waiting on the client. To resume a session at `budget_reached`, change its budget or remove the budget.